Sessions gain a route to the Anthropic API that doesn't pass through Claude Code's self-hosted Agent Proxy during one planned operation: rolling back a proxy update. The rollback is preceded by reopening direct API access for the runners, and for as long as it stays open, sessions can use it as well. Where a runner registers directly, its sessions keep using the proxy, although their tokens remain valid outside it.